**Q: How do I stop my MCPB server from reading files or launching programs that it shouldn't?**

You write those limits yourself, in the tool handlers. An MCPB bundle is a local MCP server packaged with its runtime, and nothing restricts it at the platform level. The manifest offers no filesystem scoping and no network scoping, so no setting in `manifest.json` will confine the process.

The build-mcpb skill in the mcp-server-dev plugin gives two rules that follow from this. Every path must be validated, and every process spawn must be allowlisted. For a server that exposes a configured root directory, validation includes refusing any path that escapes that root. The skill's `references/local-security.md` file covers path traversal, sandboxing and least privilege.